How many tokens did each lesson plan cost? A developer at a teacher-tools company tried to answer by subtracting the "tokens left" value on one Claude API response from the value on the previous one. The differences came out as 0, 1,000 or 2,000, never anything in between.

That pattern comes from rounding. The Claude API rounds `anthropic-ratelimit-tokens-remaining`, `anthropic-ratelimit-input-tokens-remaining` and `anthropic-ratelimit-output-tokens-remaining` to the nearest thousand, so these headers are approximate. They suit a question like "is this job close to being rate limited?" and don't suit per-request accounting. A prompt that only just fits under the reported figure may not fit under the real one, so pacing code should leave a margin.

For call counts, the header to read is `anthropic-ratelimit-requests-remaining`, which states how many requests are left before the client is rate limited.